**`.addResource(...)` versus `Resource.ofGitHubRepository(...)`**

`.addResource(...)` and `SessionCreateParams.Resource.ofGitHubRepository(...)` both accept a `BetaManagedAgentsGitHubRepositoryResourceParams`, the Java description of a GitHub repository for a Claude Managed Agents session (beta). They serve different cases. The builder method takes the params as they are. The static factory wraps them, which is how the entries of a multi-repository list are made.

```java
// one repository, no wrapper
SessionCreateParams.builder().addResource(repo);

// list entries, each wrapped
var resources = List.of(
    SessionCreateParams.Resource.ofGitHubRepository(frontend),
    SessionCreateParams.Resource.ofGitHubRepository(backend));
```

`repo`, `frontend` and `backend` are built params objects.